**Effort levels for Claude Opus 5**

The effort parameter controls how much Claude Opus 5 thinks, and its default is `high`. Start with `high` and adjust based on your evals.

- `low` and `medium` produce strong quality at a fraction of the tokens and latency of higher settings. Use them liberally, wherever quality holds, as the primary control for token cost and response time.
- `xhigh` is the step up for demanding coding and agentic work.